# Briefing: how registry-browser builds and searches its index

**Subject.** The registry-browser skill belongs to the Legal Builder Hub plugin in Anthropic's GitHub repository anthropics/claude-for-legal. It finds community legal skills in watched registries, the skill collections on the user's watchlist. This briefing covers the path from watchlist to search.

**Input.** The list of watched registries comes from the plugin's configuration file, `~/.claude/plugins/config/claude-for-legal/legal-builder-hub/CLAUDE.md`, which the skill loads first.

**Fetching.** The skill's instructions to Claude depend on the kind of registry. For a GitHub repo, Claude is told to fetch the `skills/` directory listing and the frontmatter of each `SKILL.md`. Frontmatter is the metadata block at the top of the file, and the fields needed are the name and the description. For a marketplace-style registry, Claude is told to fetch the registry's index.

**Caching.** The index is stored locally in `references/registry-cache.json`, and the stated reason is to make browsing fast. Two conditions trigger a refresh: the cache is more than 7 days old, or a refresh is requested.

**Matching.** A query is matched against skill names and descriptions, the same two fields collected from the frontmatter of GitHub-hosted skills. Simple keyword matching is treated as sufficient, on the skill's reasoning that these registries are small enough that fuzzy search is overkill. Browsing by category is also supported, provided that the registry organizes its skills that way.